**What guard belongs in front of history-pruning code that runs after Claude's threshold compaction?**

Check that the block really holds a summary. On the Claude Messages API, threshold compaction (beta `compact-2026-01-12`) can return a `compaction` block even when no summary was generated. Its `content` is then `null`, which the Python SDK exposes as `None`. The API ignores a block like that and compacts nothing, so the original messages must remain in the conversation.

```python
has_summary = any(
    block.type == "compaction" and block.content is not None
    for block in response.content
)
```

Prune only when `has_summary` is true. If you use async tools, be more cautious still: a tool call may be running at the `compaction` block, and keeping the originals is the only choice that is always safe.